Visitor Management is a tag of the Zoom Rooms API that handles visitor invitations. According to the `rooms.md` inventory in the partner-built Zoom plugin (anthropics/knowledge-work-plugins), the collection path lists visitors by location and sends invitations, while the path with an invitation ID reads, updates and deletes a single invitation. The operation IDs are shown beside each call:

```
GET    /visitor/invitation                  invitationList
POST   /visitor/invitation                  createInvitation
GET    /visitor/invitation/{invitationId}   getInvitation
PATCH  /visitor/invitation/{invitationId}   updateInvitation
DELETE /visitor/invitation/{invitationId}   deleteInvitation
```